Reviewers who need precise excerpts from a transcript are served by setting `word_time_offsets=true`, and stereo call recordings call for `channel_separation=true`. Both preferences belong to offline transcription done for audits, quality-assurance scoring or archival search, where batch mode is the advised way to run Zoom Scribe. The guidance comes from the "Compliance / QA Processing" scenario of `scribe`, a skill in the partner-built Zoom plugin for Claude.